**Multishot examples and realistic inputs**

Multishot examples are input/output pairs given to Claude to show what a good response looks like. The Claude Cookbook notebook "Generate synthetic test data for your prompt template" (August 16, 2024), which runs on `claude-sonnet-5-5`, says that giving Claude examples is perhaps the best way to improve its performance. It adds that producing realistic inputs is half the battle in getting ideal pairs, and that input half is what the notebook helps generate.